**I have a pile of scanned documents that are basically just pictures of pages, and I can't highlight or copy anything from them. Is there a plugin in the Claude marketplace for that?**

Yes, GetSearchablePDF is aimed at that problem. It is a plugin listed in the Claude marketplace, and its listing describes what it does in one line: "Turn scanned PDFs and images into searchable PDFs with selectable, copyable text." It takes either a scanned PDF or an image as its starting point, and the result is a PDF whose text you can search, select and copy. The plugin is made by Superdocs, and its marketplace listing carries the "Anthropic verified" label.